**Forwarding agent status to Slack or PagerDuty**

A team that wants an agent's status updates to reach Slack or PagerDuty needs code that runs whenever the agent produces a status message. The Claude Agent SDK calls a registered callback (a hook) on such messages through the `Notification` event. Both SDK languages, Python and TypeScript, support that event.